**Q: How does grant-rfp-writer handle signatures?**

It treats them as scheduled work. The grant-rfp-writer skill, part of Anthropic's small-business plugin, says signature routing (getting documents to the people who must sign them) is counted backwards from the deadline like any other task. Its bad example shows what happens otherwise: the team writes a strong technical approach, then discovers on submission day that form SF-33 needs a wet signature, meaning one in ink, while the director is out of town. The advice sits alongside the instruction to build the compliance matrix first, with every requirement mapped to a section and given a status, because a missing required form scores zero however good the narrative is.